Seeing `cmek_key_disabled` in a Claude Messages API response means the request went to a workspace whose customer-managed encryption key (CMEK) is disabled. The code arrives with a 400 status, and requests in that workspace return it while the key remains disabled. Re-enabling the key brings back access to the protected data, but the requests that failed during the disabled period aren't retried.